**Q: End of a prior-auth-review-skill run: what do I see?**

You see a concise completion message followed by three choices. The skill, from Anthropic's anthropics/healthcare repository, has Claude summarize the request details, meaning the ID, member, service and decision outcome. If the prior authorization (PA) request was approved, the message also shows the authorization number and validity dates. It lists the files generated, namely the waypoint files and the notification, and gives next steps based on the type of decision. Claude then offers to let you view the decision letter, start a new PA review, or exit.